A machine learning engineer has to choose which model will direct a group of smaller helper programs, and he wants evidence from a company that tested several generations. L'Oréal offers one such account. Its conversational analytics system uses Claude as the orchestrator of 15+ specialized agents, also called sub-agents, that handle functions such as calculations and product data. Thomas Menard, Head of Agentic Platform and LAB at L'Oréal, reported: "Through our tests, it's been proven that Claude 3.7, then 4 and now 4.5 Sonnet are by far the most capable and advanced models when it comes to drive sub-agents to fulfill the user needs." The claim is Menard's, it rests on L'Oréal's own tests, and it covers those three versions in the specific role of driving sub-agents.